If Claude Desktop on Windows still reaches an SSH remote session host directly after that host was given a jump host, the app's built-in SSH client is making the connection, and it ignores the new jump host for now. Quitting and reopening Claude Desktop resolves this. At the first connection after the restart, a host that has been given a jump host moves from the built-in client to the OpenSSH client.